# Which URL and credentials for Update Work Item?

Update Work Item is a beta endpoint that merges metadata changes into a work item, a unit of work in a self-hosted environment. The URL and authentication depend on the platform where the call is made.

**On the Claude API**, call `https://api.anthropic.com/v1/environments/$ENVIRONMENT_ID/work/$WORK_ID` with a Claude API key in `Authorization: Bearer $ANTHROPIC_API_KEY`.

**On Claude Platform on AWS**, call `https://aws-external-anthropic.$AWS_REGION.api.aws/v1/environments/$ENVIRONMENT_ID/work/$WORK_ID` and sign the request with SigV4. In curl, these options do the signing and supply the session token and workspace:

```bash
--aws-sigv4 "aws:amz:$AWS_REGION:aws-external-anthropic" \
--user "$AWS_ACCESS_KEY_ID:$AWS_SECRET_ACCESS_KEY" \
-H "x-amz-security-token: $AWS_SESSION_TOKEN" \
-H "anthropic-workspace-id: $ANTHROPIC_AWS_WORKSPACE_ID"
```

**On Claude Models on Google Cloud (Anthropic managed)**, the project and workspace are part of the URL:

```
https://claude.googleapis.com/v1/projects/$ANTHROPIC_GOOGLE_CLOUD_PROJECT/locations/global/workspaces/$ANTHROPIC_GOOGLE_CLOUD_WORKSPACE_ID/invoke/v1/environments/$ENVIRONMENT_ID/work/$WORK_ID
```

The bearer token comes from gcloud:

```bash
-H "Authorization: Bearer $(gcloud auth application-default print-access-token)"
```

**Headers in common.** The example requests for all three platforms send `Content-Type: application/json`, `anthropic-version: 2026-10-21` and `anthropic-beta: managed-agents-2026-04-01`. In the endpoint's definition, `anthropic-version`, `anthropic-beta` and `anthropic-workspace-id` are optional headers. Among the three examples, only the AWS one sends `anthropic-workspace-id`.

**Credentials to avoid.** Neither the environment key nor the work item's `secret` is accepted by this endpoint.